The finance lead at a marketing agency notices that a few heavy users of Claude Desktop on 3P consume far more than everyone else and asks the admin, Rafael, for a per-person ceiling. The key for this is `inferenceMaxTokensPerWindow` ("Max tokens per window", since version 1.2581.0). It takes an integer of 1 or more and caps the input and output tokens each user can spend per time window. Unset, there is no limit.

Rafael must also set `inferenceTokenWindowHours`, the window length in hours, or the cap does nothing. He should give finance two caveats. Cached tokens are not counted, so the limit does not cap the bill. And someone with both a laptop and a desktop can have a separate count on each device.